# Design note: limits on what a Claude Code marketplace catalog can claim and do

A `marketplace.json` catalog tells Claude Code which plugins exist and where to fetch them. Several checks in `claude plugin validate` restrict what a catalog may call itself, what it may send during a download, and which files a plugin may ship.

## Identity

The Error `Marketplace name impersonates an official Anthropic/Claude marketplace` blocks a catalog from posing as an official one. Five more names are reserved and also produce Errors: `inline`, `builtin`, `skills-dir`, `synced`, and `claude-plugin-test`. The message for `inline` explains that it is kept for `--plugin-dir` session plugins.

## Download requests

A plugin entry can carry `headers` or `headersHelper`, and these take effect only when the entry's source type is `archive`. On any other source type they are inert, and the validator says so in a Warning.

Even on an archive, an entry can't set every header. A request-routing or identity header in `plugins[i].headers` is removed by Claude Code at download time, and validation flags it with a Warning.

An `archive` entry that uses `headersHelper` faces two more checks. It must declare `"strict": false`, or validation fails with the Error `Plugin "x" sets headersHelper but is not "strict": false`. It should also pin the archive through `plugins[i].source.sha256`; without the pin, the Warning is `Plugin "x" fetches its archive with a headersHelper but sets no sha256 pin`.

## Filesystem writes

A plugin must not include a link at, or anywhere inside, a `.mcpb-cache` folder. Claude Code may unpack the plugin's MCP bundles through such a link, which could write files outside the plugin. The validator reports an Error against `plugins[i].source`, and deleting the link is the fix.